FORMS.md is a file in the pdf skill of the research-agent demo, a multi-agent research system in the GitHub repository anthropics/claude-agent-sdk-demos. Its path is `research-agent/.claude/skills/pdf/FORMS.md`. The file gives Claude a procedure for filling out PDF forms, and it opens with a bold warning about sequence: "CRITICAL: You MUST complete these steps in order. Do not skip ahead to writing code." The procedure then branches into one set of instructions for PDFs with fillable fields and another for PDFs without them.